A video captioning company registered a URL to hear from Anthropic about encryption key trouble. Later it added its own storage buckets, and when one failed Anthropic's daily check, nothing reached that URL.

An organization webhook endpoint (beta on the Claude API) receives only the event types listed in its `enabled_events`, which you set when you create or update the endpoint. The company's list held key events only, so the fix is to update the endpoint and add the storage event types.

Event groups to choose from include:

- **User profile events:** Anthropic restricts or bans a user profile, or that restriction or ban ends. Anthropic doesn't send these, because delivery isn't live.
- **Encryption key events:** your key management service (KMS) keeps refusing a customer-managed encryption key, or the key works again.
- **Customer-owned storage events:** a bucket fails the daily check, or passes it again.